**A tidy finish and a firm ceiling together**

A podcast studio's show-notes agent has two requirements: wrap up neatly as its allowance runs down, and never generate without limit. The Claude Messages API meets them with two settings used together.

`task_budget` (beta) is an advisory token target for the whole agentic loop that Claude paces against. `max_tokens` is the absolute ceiling on each request and prevents runaway generation. A budget alone isn't enforced, so a hard cap on cost or latency needs a reasonable `max_tokens` beside it. In Python with Claude Opus 5.6:

```python
client = anthropic.Anthropic()

with client.beta.messages.stream(
    model="claude-opus-5-6",
    max_tokens=32000,
    output_config={"task_budget": {"type": "tokens", "total": 64000}},
    messages=[{"role": "user", "content": "Draft show notes with sources."}],
    betas=["task-budgets-2026-03-13"],
) as stream:
    response = stream.get_final_message()
```

If a response hits the ceiling, it is truncated with `stop_reason: "max_tokens"`.